Tomás runs the front end for a remote fitness studio. He needs to take an instructor's video out of one particular spot on the page and wants to name that spot exactly. The Zoom Video SDK for Web lets `detachVideo()` take a second argument: `stream.detachVideo(userId, specificElement)` detaches that user's video from the one element passed in. The video-rendering guide of the Zoom plugin for Claude locates the element with a selector of the form `#video-${userId} video-player`, meaning the `video-player` element inside a container whose ID is built from the user's ID.

```javascript
const specificElement = document.querySelector(`#video-${userId} video-player`);
await stream.detachVideo(userId, specificElement);
```

Tomás's containers need IDs such as `video-${userId}` for this selector to match.